# Reading two log lines from a Sign in with Claude redirect URI

An on-call engineer opens the access log of an app that uses Sign in with Claude, a Beta Service whose endpoints, parameters and behavior can change. Two requests reached the app's redirect URI, both sent there by `auth.claude.com`.

```text
https://app.example.com/claude/callback?code=AUTH_CODE&iss=https%3A%2F%2Fidentity.anthropic.com%2Fusers&state=RANDOM_STATE
```

```text
https://app.example.com/claude/callback?error=access_denied&error_description=the+user+declined+the+request&iss=https%3A%2F%2Fidentity.anthropic.com%2Fusers&state=RANDOM_STATE
```

**What the lines share.** Each one has `state`, the random value that the back end created when the sign-in began, and `iss`, which names the issuer. The first is an approval, so it holds a one-time `code`. The second shows what a decline looks like: `error` and `error_description` stand where the code would be.

**What the handler should have done with both.** It compares `state` with the value stored in that browser's own session, then tests `iss`, then looks for `error`, in that order. Decoded, `iss` has to read exactly `https://identity.anthropic.com/users`, although the redirecting host is `auth.claude.com`. A missing or mismatched `state` or `iss` ends processing with a redirect to an error page, which keeps the code from staying in the address bar.

**What follows line one.** The back end should post the code, the stored PKCE code verifier and its client assertion (a short-lived JWT from the app's identity provider) to `https://auth.claude.com/v1/oauth/token` without delay. A code works once and is dead after 5 minutes. The ID token returns directly to the back end, so the browser never carries it.

**What follows line two.** The handler stops and reports that the sign-in didn't complete. The engineer shouldn't count every `access_denied` as a refusal, since users who can't approve the request produce the same error.